**Worked example: containment when shipment has not been verified**

Suppose a nonconformance report (NCR) covers work orders WO-88412, 413 and 414, and names Example Hydraulics as the customer. Finished goods has been checked and holds none of the parts. Nobody has checked the customer locations. This is how the ncr-writeup skill in Anthropic's Claude for Manufacturing plugin directs Claude to proceed.

Containment is ordered customer side first: `installed_at_customer`, `at_customer`, `in_transit`, `wip_at_machine`, `finished_goods`. Parts inside a customer's product are the escape, with a contractual clock running, whereas stock on the plant's shelf can wait an hour. Two of the five rows look like this:

| Location | Suspect qty | Action | Urgency |
|---|---|---|---|
| Installed at customer | **not checked** | Confirm with the customer whether any of the lot was installed | immediate |
| Finished goods | 0 (checked, none on hand) | — | routine |

The quantity cells follow the `checked` field, not `qty`. Printing "0 parts" in the first row would state something false.

With customer locations unchecked and a customer named, shipment is plausible, so the escape counts as possible. Claude is to set `escape_possible`, leave `escape_detected_at` null, and draft the escape notification marked conditional on the shipment check. The check becomes an action with an owner to fill: "Confirm whether any of WO-88412/413/414 shipped on Example Hydraulics's 7 and 19 Sep orders."

Had containment placed suspect parts at or past the customer, the notification would be the immediate next output, with the required content and the contractual clock stated at the top. It is chained to containment so that no one must remember it separately against a 24 to 48 hour window. The skill says missing that window is a bigger problem than the defect.